**`callout` in differentiation.json gets set apart from the rest of the teacher plan, correct?**

Correct. In the `k12-lesson-differentiation` skill (anthropics/k12-teacher-skills), a `callout` is something the teacher has to find at a glance in the middle of a lesson. When that document is rendered as a Claude Doc, Claude makes the callout stand apart from the script around it by giving it a block of its own. The skill names two forms for that block: a quote block or a one-cell table. Either way, the callout's label appears in bold on the first line.